After a museum moved its website to a new system, many old exhibition pages stopped working. Tomás, the communications officer, knows that blogs and newspapers still link to those dead addresses. He has time to fix only a handful and wants a short set of candidates.

The skill `ahrefs-broken-link-reclamation`, part of the Ahrefs Skills - Automations.app plugin in the Claude marketplace, is built for that case. It uses Ahrefs broken backlink data, meaning data on outside links whose target no longer works, to propose a small list of fixes. The proposals take two forms: URL restorations, which bring an address back, or equivalent redirects, which send the old address to a matching page.

The skill proposes, and the plugin's twelve skills are read-only, so restoring pages and setting redirects remains work for Tomás and his web team. He gets the plugin by selecting "Add to Claude" on its claude.com listing.